A vice president who trains new bankers wants to show her class, in order, how correspondence to buyers gets drafted when a company is being sold. She would like a sequence short enough to fit on a whiteboard.

The process-letter skill in the Investment Banking plugin, from Anthropic's anthropics/financial-services repository, lays out a five-step workflow she can copy:

1. Determine the letter type.
2. Draft the initial process letter or the instructions for the indication of interest (IOI), the buyer's first-round submission.
3. Draft the final bid or second round letter.
4. Draft the management meeting invitation.
5. Produce the output.

The type is settled first, and steps 2 to 4 each list the contents for particular kinds of letter. Step 5 calls for a Word document (.docx) with professional letter formatting, a firm letterhead placeholder and a track changes version for client review.